**Q: Where's the setting that limits who can use Claude in our Slack workspace?**

For Claude Tag, go to **Claude's access > Channels > Slack** at `claude.ai/admin-settings/claude-tag/channels/slack` and open the **Advanced** tab. Under the **Access** group is a toggle that controls who in your Slack workspace can use Claude at all.

Two things can trip you up. First, you must be an Owner of your Claude organization to change the toggle. Second, its label depends on your plan, so instructions from a colleague at another company may not match your screen. Enterprise organizations see **Restrict to roles with Claude Tag access**, and Team organizations see **Restrict to your organization**. The toggle is off by default on both plans.